**Does a reminder count as Engaged or Scheduled in Claude Tag analytics?**

*I asked Claude in a Slack channel to remind me about something. I figured that lands under Scheduled since it happens later.*

It lands under Engaged. On the Claude Tag analytics page at `claude.ai/analytics/claude-tag`, the Engaged category covers threads where someone @-mentioned Claude, replied to Claude, or asked it for a reminder. Your request is the third case.

Scheduled is reserved for recurring scheduled work. Both are billed categories, and each appears as an approximate share of channel spend for the period you select. The two remaining categories are Proactive, for work Claude began before anyone addressed it, and Monitoring, for unbilled channel reading.